The etoro connector for Claude, etoro's official read-only link between an etoro account and Claude, provides three tools. Its Claude marketplace listing names them as follows:

```
execute-read
get-all-routes
get-route-spec
```

These are the tools Claude has when the user asks about their etoro account or about market prices through the connector.